An embedded-systems programmer on Windows has committed everything, yet Claude Code in auto mode acts as if unsaved changes were sitting in her repository. Her toolchain came with MSYS2, and the `git` on her machine is the MSYS2 one.

Claude Code 2.1.349 (December 16, 2026) changed auto mode on Windows to assume you have uncommitted work when `git` comes from Cygwin or MSYS2. Auto mode is one of Claude Code's permission modes. With either of those two Git builds it makes the assumption instead of checking, so a clean repository makes no difference.

To let auto mode check, she puts Git for Windows first on `PATH`, the list of folders searched for commands, ahead of the MSYS2 folder. A Cygwin user would reorder `PATH` in the same way.